**What is the `auto_raise` object on a spend limit increase request made of?**

*Q: Hi all, I was poking at the Claude API's Get Spend Limit Increase Request response and spotted something called `auto_raise`. Where exactly does it live, and what should I expect to find in it?*

It sits inside the `spend_summary` object, not at the top level of the response. Anthropic's example for this Claude API endpoint shows `auto_raise` with three fields:

```json
{
  "expires_at": "2019-12-27T18:11:19.117Z",
  "reverts_to": {
    "amount": "50000",
    "type": "amount"
  },
  "spend_limit_increase_request_id": "spend_limit_increase_request_id"
}
```

The `expires_at` field is a timestamp. The `reverts_to` field is itself an object, shown with `type` set to `"amount"` and an `amount` of `"50000"` written as a string. The third field is `spend_limit_increase_request_id`, the same name that the endpoint uses for its path parameter.